**Six-year retention for Claude compliance records**

Six years is how long the activity feed and transcripts of remote sessions, which run on Anthropic's servers instead of a member's machine, are kept, however short the organization's Claude Enterprise retention window is. The same six years applies to local Cowork and Claude Code session transcripts only when no finite custom window exists; with one in place, those local transcripts follow it. These rules make up the separate retention model for data reached through the Compliance API.